Viktor, an observability engineer, wants Claude Code's hooks to show up in his traces, with more content attached to the spans. He committed two variables to his repository's project settings, and nothing new reached his collector.

The feature he wants is detailed beta tracing, which adds content-bearing span attributes and the `claude_code.hook` span. It takes two variables: `ENABLE_BETA_TRACING_DETAILED` set to `1`, and `BETA_TRACING_ENDPOINT` set to an OTLP/HTTP collector endpoint. Both are ignored in project and local settings, which explains his empty result. He moves them to his shell, with his own collector's address in place of the example:

```bash
export ENABLE_BETA_TRACING_DETAILED=1
export BETA_TRACING_ENDPOINT="https://collector.example.com"
claude
```

For interactive CLI sessions, his organization must also be allowlisted for the beta.